Projects, contacts, documents, notes and tasks kept in Filevine can be retrieved and worked with from Claude, as can other Filevine resources and workflows that are supported. The integration that handles this is the Filevine API Connector, which the Claude marketplace presents on its Filevine plugin page as a way to use Filevine data from Claude.